**Q: How much smaller is an earnings update than an initiation report, by the earnings-analysis skill's numbers?**

The earnings-analysis skill, in the earnings-reviewer plugin of Anthropic's financial-services repository, compares its earnings update on quarterly results with an initiation report, which covers the complete company:

| Aspect | Earnings update | Initiation report |
|---|---|---|
| Length | 8-12 pages | 30-50 pages |
| Words | 3,000-5,000 | 10,000-15,000 |
| Tables | 1-3 summary | 12-20 comprehensive |
| Figures | 8-12 | 25-35 |

The tables differ in kind as well as in count: the skill calls the update's tables summary tables and the initiation report's tables comprehensive ones.